**When error logs are clean but thinking may be stale**

An absence of 400 errors doesn't show that a Claude Haiku 5.5 integration keeps its history intact. On that model, as on Claude Fable 5.1, Claude Opus 5.5, and Claude Sonnet 5.5, thinking blocks can fail the Claude API's prefix check (the content before them changed) and still reach Claude when `prefix_mismatch_behavior` is unset. Detecting this in production takes three steps: add the beta header `thinking-binding-controls-2026-08-01`, keep the setting unset, and record `input_transformations` from each response. The model receives the same input as it did without the header.